# Comparing the Tools of the Claude Code Discord Plugin

The MCP server of the Discord plugin gives the assistant five tools: `reply`, `react`, `edit_message`, `fetch_messages` and `download_attachment`. The first three change what appears on Discord, and the last two bring content back to the assistant.

| Tool | What it does | Constraint |
| --- | --- | --- |
| `reply` | Sends to a channel | Max 10 files, 25MB each |
| `react` | Adds an emoji reaction to any message by ID | Custom emoji need `<:name:id>` form |
| `edit_message` | Edits a message sent earlier | Only the bot's own messages |
| `fetch_messages` | Pulls recent channel history, oldest first | Capped at 100 per call |
| `download_attachment` | Downloads all attachments of one message | Targets a specific message by ID |

`reply` takes `chat_id` and `text`. Two optional inputs extend it: `reply_to`, a message ID that gives native threading, and `files`, absolute paths for attachments. The tool auto-chunks its text, attaches any files to the first chunk, and returns the ID or IDs of what it sent.

`react` and `edit_message` differ in reach. A reaction can go on any message, and Unicode emoji work directly. An edit is limited to messages that the bot posted itself, which suits progress updates in which "working…" is later replaced by the result.

Showing that the assistant is busy takes no tool at all. Discord displays "botname is typing…" while a response is being prepared, because inbound messages set off the typing indicator automatically.